Sofia, a QA engineer, often starts her team's TypeScript chatbot just to see whether it connects to a Model Context Protocol (MCP) server and which tools come back. The current code builds the Anthropic client at startup, even in runs where she never asks a question.

The TypeScript version of the "Build an MCP client" tutorial uses lazy initialization instead, meaning the object is created only when it is needed. Inside the `MCPClient` class, a private field starts as `null` and a getter fills it:

```typescript
private _anthropic: Anthropic | null = null;

private get anthropic(): Anthropic {
  return (this._anthropic ??= new Anthropic({
    apiKey: process.env.ANTHROPIC_API_KEY,
  }));
}
```

The first read of `this.anthropic` constructs the client from `@anthropic-ai/sdk` with the key in `ANTHROPIC_API_KEY`. The `??=` operator stores it, so later reads return the same instance. Sofia's connection checks, which never read that property, do not create it.